**A configuration update lands in the middle of a conversation**

Say a deployment alters a request setting while an agent is partway through a Claude message thread (beta). If that setting is a fixed field, the next turn no longer matches what the thread stored, and the Messages API rejects it with status 400 and a message identifying the offending fields. Restoring the old value lets the thread go on; adopting the new value requires a new thread. The code on this error is `thread_fingerprint_mismatch`.